To find out for certain which connectors a Claude for Legal plugin includes by default, open the `.mcp.json` file in that plugin's directory of anthropics/claude-for-legal, which CONNECTORS.md calls the authoritative list. According to the summary table in CONNECTORS.md, two entries are common to all 12 plugins, whatever the practice area. They are Slack and Google Drive, the latter under the identifier `gdrive`.